**My background export blew up halfway. How do I report that?** Hi all, first week with async tools on the Claude Messages API. I'd already told Claude the export was running, and then the worker died. Is there a way to say it went wrong?

Yes. Send another `tool_result` block for that call with `status: "failed"`, which marks the call as ended with an error. It's equivalent to `is_error: true`, so use one or the other. A block can't carry both `status` and `is_error`.

The `content` of a failed result must be text and can't be empty, so describe the failure and name the job. Late results like this one need Claude Opus 4.8 or a newer model and the wait tool (`wait_20261101`) in `tools`. In batch processing, `tool_result` blocks can't have `status` at all.